The seo-ai-visibility audit checklist from Anthropic's Small Business plugin includes technical checks on security, usability and duplication. A site passes with HTTPS everywhere and no mixed content, a mobile layout that is readable and tappable at phone width, and main content that shows up in a couple of seconds on a normal connection. It must have no broken links in the main navigation or on what the checklist calls money pages. Duplicate content fails, with the example given being one paragraph repeated across ten location pages with the town swapped.